**Go/no-go worksheet for an EFS offering on Amazon Bedrock**

Fill this in before committing engineering time. Enterprise Frontier Safeguards (EFS) places retained prompts and responses in storage under the customer's control. To offer it, a company becomes an EFS platform.

**Part A: fit**

- Do you serve Claude to your own customers (end customers) through Amazon Bedrock? The platform program is for companies that do.
- Are the models you serve among those EFS covers? The offering applies to those models.

**Part B: stop conditions**

- Does the traffic include protected health information (PHI)? Don't use EFS for it. Having a Business Associate Agreement (BAA) with your cloud provider makes no difference.
- Does your company have a BAA with Anthropic? Then EFS is not currently available for your organization on this platform.

**Part C: readiness**

- Have your Anthropic and AWS account teams given permission to apply as a platform?
- Is AWS CLI 2.42.0 or later installed?
- Is the `ant` CLI signed in to your Anthropic organization as an Organization Admin?

**Part D: sort your end customers**

Place each end customer in one row, according to eligibility and to who holds the S3 bucket and KMS key.

| Row | Condition | Storage | Safety Case reviewer |
| --- | --- | --- | --- |
| 1 | Eligible, bucket and key with you | Your bucket | You |
| 2 | Eligible, bucket and key with them | Their bucket | The end customer |
| 3 | Not eligible | Amazon's storage | Amazon |

The customers in row 1 are the ones whose Safety Cases your own company reviews.